# Timeline of the environment setup in a `modernize-preflight` run

This sequence follows part of what the code-modernization plugin's preflight command instructs Claude to do when both a target stack and `--source <path>` are supplied.

**Before the checks.** Claude verifies that the source directory exists and is not the filesystem root or the user's home directory. If `legacy/$system` (the plugin's location for the system's code) does not exist yet, it runs `mkdir -p legacy && ln -s <absolute path> legacy/$system`, or on Windows `cmd /c mklink /J legacy\$system <absolute path>`. An existing path that points elsewhere is reported and left unchanged.

**Questions go out.** Check 0's five questions for the user are sent through the AskUserQuestion pop-up tool and kept out of chat text. The tool's limit is four questions per call, so 1–4 go first and 5 follows in a second call. Every question has a "Don't know" choice and accepts a typed reply.

**While the pop-up is open.** The other checks proceed, as none depends on the answers. Check 2 uses `command -v` to look for `scc` (or `cloc`), `lizard` and `python3`, and gives an install one-liner for each missing tool. Lacking `scc`, assess falls back to `find` + `wc` with a coarser COCOMO index. Lacking `lizard`, `assess --portfolio` estimates complexity from decision-keyword counts. Python must be 3.8 or newer (`python` or `py -3` may be its Windows name), or the scripts behind map, extract-rules, verify and report can't run.

**End of Check 3.** The target stack is proved with a throwaway project in a `mktemp -d` directory outside `legacy/$system`: the smallest possible project is restored, built, tested once with its real package manager and test framework, and deleted. Failure to build is a finding.